# Help desk reply: "My EFS settings won't save"

**Ticket:** On Claude Platform, I chose our Amazon S3 bucket on a workspace's Data retention page for Enterprise Frontier Safeguards (EFS, in beta). The first save said EFS needs Anthropic Human Review off. Did it half-apply? I may only want Sealed Safety Data in the bucket for now.

**Reply:** Nothing was applied. That error leaves the workspace as it was, and so does the related error saying Anthropic doesn't offer Human Review of data in your own storage.

Turning off Anthropic Human Review has two prerequisites:

1. Anthropic has to approve it for your organization. An Organization Admin accepts the terms. If no terms are offered, ask your Anthropic account team.
2. Your organization's policy can't require Anthropic Human Review. A sign of such a policy is that the **Enterprise Frontier Safeguards** card might read **Ineligible**. An admin has to change it.

When both prerequisites are already met, reload the page and save once more. A returning error belongs with the account team.

You might see vaguer wording on a later attempt: that Anthropic can't check the bucket's setup, or just that workspace settings failed to update. In that case, confirm that your bucket is still chosen under **Sealed Safety Data storage** and under **Safety Case and Transcript storage**, and save again. Send a repeat to the account team.

As for saving Sealed Safety Data alone, Claude Platform allows it. Under **Safety Case and Transcript storage**, pick **Not copied to your storage**, provided the page lists that option. If it's absent, the account team is the next contact.